**Q: Is there a way to hook Claude up to Planday?**

Yes. Planday is listed in the Claude marketplace on claude.com under the description "Manage Planday scheduling (Early access)". The integration connects Claude directly to your Planday account, so that you can manage scheduling, shifts and team absences through natural conversation, asking Claude in ordinary language for what you need. The listing presents it as an early-access offering. You add it from the marketplace page at claude.com/marketplace/plugins/planday with the "Add to Claude" button.